# Architecture decision record: scanning a large repository for defects

**Status:** proposed, pending evaluation.

**Problem.** A nightly job inspects source files that can be reviewed independently of one another. Together they exceed one context window. We want to use two Claude models.

**Option 1: advisor.** A smaller model runs the loop and escalates on demand to a frontier model for plans and corrections. Frontier cost tracks how often the smaller model gets stuck. The pattern fits serial work with occasional hard spots, such as a coding agent that takes many turns between a few real decisions. Our job is not serial, so this option is rejected.

**Option 2: orchestrator.** The frontier model runs the loop, plans, dispatches the bulk work and synthesizes the results. Frontier cost tracks how hard the pieces are to coordinate. The pattern fits work that fans out across genuinely independent files, documents or cases, particularly when there is more than one context window of it. This option is selected for trial.

**Acceptance test.** On our own files, the pairing must be compared with two baselines: the same model at lower effort, and the next model down running alone. If we later add an advisor to another service, that pairing needs a recheck at each model release, since a release moves both the capability gap and the price ratio.

**Latency add-on.** To shorten the run, we may tell the agents that time matters and show them the elapsed time. The Claude Cookbook recipe "Multi-agent teams under latency pressure and budgets" (`patterns/agents/latency_multi_agent.ipynb` in `anthropics/claude-cookbooks`) does this for a team.

**Risk.** When Anthropic measured a team with the elapsed-time changes, the lead agent rarely started helpers. Our design depends on delegation, so the trial will count how many helpers start.